Only one address gets tested when you save: the one you're using at that moment. A production server or a coworker's network can be missing from the list without that test catching it. Tomorrow's connection goes untested too, which matters because mobile and home addresses can often change with no notice. List your present network along with all the others before clicking **Save** on the IP allowlist, a beta setting for Claude Platform and Claude Enterprise organizations.